An engineer at a hotel booking company maintains the OAuth authorization server. Agents from the company's self-hosted Claude Managed Agents deployment will soon ask it for access tokens, and she wants to know what will arrive at the token endpoint before she writes a parser.

What arrives is a workload authorization grant, which the deployment signs and trades for an access token. The grant is a JSON Web Token (JWT). The deployment sends it under the JWT bearer grant type defined in RFC 7523, along with two parameters: `resource`, which names the MCP server, and `scope`, which names the access requested. When `scope` is absent, the server's default applies.

The JWT's `typ` header is `oauth-wag+jwt`, following the Workload Authorization Grant draft specification. Her server has to check that header value on every request, alongside the signature and claims.